Marco maintains a Claude-powered support-ticket router and deploys it to Google Cloud every day. He has never made an encryption key in the project, though, and wants to know what access to request from his cloud administrator so that Claude can use a key his team owns.

Customer-managed encryption keys (CMEK) with Google Cloud KMS require two basics in Google Cloud. The Cloud KMS API must be turned on. The person doing the setup must also be able to create key rings, which are the containers that hold keys, create keys, and set IAM policy on them. The role `roles/cloudkms.admin`, or an equivalent, covers this.

Setting IAM policy matters because the setup does not end with creating a key. Marco must also grant Anthropic's service account access to the key, and that grant is an IAM policy binding.